**Q: Budget of "500" on a Claude Managed Agents session: five hundred what? Tokens, dollars?**

Cents. A budget amount of "500" is $5, and a $500 cap would be "50000". Budgets were added to Claude Managed Agents on August 7, 2026, as a hard cap on a session's spend, and that spend is priced at public list rates.

There are two places to set one. You can put a budget on a single session, or you can give the same budget to a deployment, which applies it to each session it starts. A deployment budget of "500" therefore gives every session its own $5 cap. A session that reaches the cap pauses with the `budget_reached` stop reason.